The Protocol Foundation subskill, Step 2 of the clinical-trial-protocol skill in the anthropics/healthcare repository, has a warning for the case where its output file, `waypoints/02_protocol_foundation.md`, already exists. Claude reports that the phase appears complete and offers three options. Regenerating overwrites whatever the file currently contains.

```
Warning: Phase 2 appears to be already completed.
Files exist: waypoints/02_protocol_foundation.md
Would you like to:
  1. Skip Phase 2 and continue to Phase 3
  2. Regenerate Phase 2 (will overwrite existing content)
  3. Exit
```